`shared/evals/report/` is the directory of the Claude API skill that provides its two eval report builders. `build-report.mjs` is the full one and `build-report-lite.mjs` is the lightweight one. Each accepts the same argument, the flow directory `.claude/hillclimb/<flow>/` where an eval's results are stored, and each writes `trajectory/scores.tsv`. Since they share that input and that output file, availability alone decides which to run. The full builder is used when it sits next to the lite one in the extracted skill directory, and the lite builder is used otherwise.